Naming the end customer's project is required on every Enterprise Frontier Safeguards (EFS) request that a platform sends to Claude on Amazon Bedrock, and leaving it out can mean the request is served without EFS. That requirement carries a restriction to plan for when routing a customer's traffic: once a request identifies an end customer's project, it can't also use an application inference profile.